**Q: A Bash command hit its timeout and got moved to the background. How would my code know that happened? I'm on the Claude Agent SDK for TypeScript.**

Read `timedOutAfterMs` on `BashToolOutput`, the output type for the Bash tool. Version 0.3.210 of the TypeScript SDK added this field, and it is set when a command is auto-backgrounded on timeout, meaning the command was moved to the background automatically once it timed out. A check for whether the field is set tells your code that this happened to the command. The field requires version 0.3.210 or a later release.